A small business advisor is deciding whether to send employee survey findings back to the owners she coaches or to keep them for her organization's reports. She wants to hear from someone who has tried returning them.

Sachi Shenoy, Chief Data Officer at Pacific Community Ventures (PCV), described the effect in Anthropic's case study on the community lender: "Being able to share that feedback back with business owners has been game-changing for them." The assessment is Shenoy's own. The feedback she means comes from PCV's anonymous worker surveys, gathered through AIKKA, a voice survey tool in which Claude tags transcribed answers by sentiment, emotion and theme. PCV removes names and turns the responses into feedback loops on retention and satisfaction. Most of these owners have no HR team to collect such input for them.